A theme park's ride-queue assistant already calls one Claude model through Azure. Now the team wants a second model for writing the daily park newsletter, and the developer assumes this means arranging access and payment all over again.

It doesn't, because of how Claude in Microsoft Foundry is layered. The upper level is the **resource**, where security and billing configuration live. The lower level is the **deployment**, a Claude model instance that API requests call. A single resource can contain one deployment or several.

So the developer leaves the existing Foundry resource as it is and creates a second deployment within it for the newsletter model. The resource is created first, and deployments are added to it afterward. Questions about security or billing point to the resource, while questions about which model answers a request point to the deployment.